**Search Ruby code for old model lookups instead of relying on a clean run**

An upgraded Ruby program can run without a single exception and still have lost a beta header. On Claude API version `2026-10-21`, the line below marked "Before" keeps executing while `anthropic-beta` is left unset, and `client.models.retrieve` behaves the same way. Look for `betas:` near `client.models` and move each call to `client.beta.models`. Code that checks the result class should then expect `Anthropic::Beta::BetaModelInfo`, not `Anthropic::ModelInfo`.

```ruby
# Before
page = client.models.list(betas: [beta])

# After
page = client.beta.models.list(betas: [beta])
```